**With so many stages in building a skill, how does skill-creator keep Claude from dropping one? I mostly work in Cowork, if that matters.**

It relies on a task list. The skill-creator skill in Anthropic's claude-plugins-official GitHub repository asks Claude to add the steps of its core loop (drafting, testing, evaluating, repeating and packaging among them) to its TodoList, if it has one, so that none are forgotten.

Cowork does matter, because there the skill asks for one specific TodoList item: "Create evals JSON and run `eval-viewer/generate_review.py` so human can review test cases". Skill-creator's Cowork instructions note that the Cowork setup seems to disincline Claude from generating the eval viewer after running tests, and they say Claude should always generate it before revising the skill itself.